A model gateway used by a self-hosted Claude Managed Agents server has one requirement to meet before web tools are enabled. It must pass the definitions of both `web_search` and `web_fetch` along, unchanged, to a provider that runs those tools. Ask the gateway's owner to confirm this ahead of time. A gateway that rejects the two definitions makes every turn fail for agents that use the default toolset.